**Q: My plugin has hooks, an MCP server and a config file. What will create-plugin quiz me on?**

In Phase 3 (Detailed Design & Clarifying Questions), the `/plugin-dev:create-plugin` command from the plugin-dev toolkit has Claude look for gaps in each of those. Hooks, the event-driven automation component, need a decision on which events they use, whether they are prompt-based or command-based, and what the validation criteria are. For MCP (Model Context Protocol) integration, the open points are the server type, authentication and which tools. Settings, the user configuration kept in `.local.md` files, need their fields defined, along with which are required or optional and what the defaults are.